**Which way round do the two models go?**

Two models are on the shortlist for a warehouse slotting tool: one to do the work and one to give guidance. The developer assumes that any combination will do and puts the more capable model in the working role.

Claude Managed Agents (beta) restricts the pairing. The advisor, the model that the primary thread consults mid-turn, must meet a minimum capability level, and the agent's own model can't be more capable than it. Equal capability is allowed. Valid pairs follow the advisor tool's model compatibility table; a `claude-sonnet-5` agent with `claude-opus-5-6` as advisor is one.

The check runs at three points. Saving the agent with an invalid pair returns a 400 validation error, and so does creating a session. Each consultation is also checked as it starts: a pair that is no longer valid fails that consultation only, and the session carries on. Amazon Bedrock has no advisor models.